**I don't speak any Japanese. Am I right that an English-only attendee could still have followed the sessions at Code w/ Claude 2026 Tokyo?**

Yes. Sessions at Code w/ Claude 2026 Tokyo ran primarily in English. Some were in Japanese, and the agenda marked those; examples include "How to integrate Claude into your daily life" by Yuta Hayashi of Determinant, Inc. and "Code less, query more with sub-agents and data" by Kenta Yamamoto of primeNumber Inc. Live simultaneous interpretation was available in both directions throughout the event, so it covered Japanese into English as well as English into Japanese. Office hours were held in English.